After switching on her company's encryption key, the developer of a real estate listing writer drafts a note to colleagues: "Everything we have on Claude Platform is now under our key." Before sending it, she checks whether "everything" is accurate.

It overstates the coverage. Customer-managed encryption keys (CMEK) on Claude Platform leave these kinds of data encrypted with Anthropic's key:

- existing data written before the customer's key takes effect
- data that isn't at rest
- data with a TTL (time to live) shorter than 24 hours

Cache is an example of the short-lived or not-at-rest kind. For the listing writer, property photos uploaded last spring predate the key and stay under Anthropic's key, while files uploaded with the Files API after the key takes effect are encrypted with the company's.